**The `mode` parameter of `elicitation/create`**

The `mode` parameter separates the two kinds of elicitation in the Model Context Protocol (MCP). Proposal SEP-1036 (created 2025-07-22, Final) requires it, as a breaking change, on every `elicitation/create` request, set to `"form"` or `"url"`. A URL mode request, which sends the user to a browser URL, looks like this:

```json
{
  "jsonrpc": "2.0",
  "id": 3,
  "method": "elicitation/create",
  "params": {
    "mode": "url",
    "elicitationId": "550e8400-e29b-41d4-a716-446655440000",
    "url": "https://github.com/login/oauth/authorize?client_id=abc123&state=xyz789&scope=repo",
    "message": "Please authorize access to your GitHub repositories to continue."
  }
}
```

SEP-1036 is a historical record; the current specification is authoritative.